# Troubleshooting: a proxy-held credential appears in a session transcript

**Applies to:** Claude Code sessions behind a self-hosted Agent Proxy.

**Symptom.** A secret from the proxy's secrets file shows up in a session's transcript, although its entry's `allowed_hosts` lists no Anthropic host.

**Expected behavior.** The proxy doesn't send Anthropic these credentials:

- the credentials of the proxy's own cloud identity
- a secret from the secrets file, or a Google Cloud ID token that the proxy creates, when the entry's `allowed_hosts` includes no Anthropic host

**Cause to check.** That rule has an exception for responses. A service can repeat a credential in its response to the session, and a call that uses the proxy's cloud identity can return one. The session, the Claude Code process that does the work as the runner's user, has your services' credentials added to its requests by the proxy. If a response echoes one back, the session reads it, and what the session reads can reach Anthropic.

**How it travels.** The proxy runs in your network, yet API calls still go to Anthropic: model calls, claude.ai connector calls, token redemption, and the transcript of what Claude reads and writes. Anthropic holds the session's transcript and queue. The proxy decrypts the session's API calls, and on some API routes, model calls included, it redeems the session's token for its Anthropic token, one that the Anthropic API accepts directly. When a session's tokens also work without the proxy, as on a runner that registers directly, the proxy can pass the connection through undecrypted.

**What to inspect.** Look at the responses from the hosts in the entry's `allowed_hosts`, and at responses to calls made with the proxy's cloud identity, for the credential's value.